**True or false: five claims about Claude Fable and Claude Mythos models**

*"Any strong Claude model can advise Claude Fable 5.2."* False. When Claude Fable 5.2 is the executor (the model that consults another through the advisor tool), the advisor must be `claude-fable-5-2` or `claude-mythos-5-2`.

*"Thinking blocks pass both ways between Claude Fable 5.1 and Claude Fable 5.2."* False. Claude Fable 5.2 reads the blocks of earlier-released models on the Claude API and, where offered, Google Cloud Vertex AI, but none of those models reads its blocks. Its blocks are also valid only in the producing account or a linked one, and the history-editing check on altered earlier turns is enforced for all accounts.

*"Claude Fable 5.1 brought new API features as well as better results."* True. It added per-message `effort`, turn-scoped `clear_at` system messages, progress updates through `thinking.display: "updates"`, and content provenance. Against Claude Fable 5 it is stronger at computer use, vision, long-context retrieval, multistep research, long-running agentic coding, and knowledge work with documents, spreadsheets and slides.

*"Mythos models never refuse."* False. The claim fits Claude Mythos 5, successor to the invitation-only `claude-mythos-preview`, which ran no safety classifiers and so does not produce `stop_reason: "refusal"`. Claude Mythos 5.1 applies safeguards that depend on the access program, and code calling it has to handle that stop reason.

*"Claude Fable 5.1 works under zero data retention by default."* False. As a Covered Model it requires 30-day retention, and zero data retention (ZDR) is possible only with Anthropic's express authorization. ZDR organizations see `400 invalid_request_error`, the same result as on Claude Fable 5.